**Q: I assumed a marketing company like Advolve would only use Claude for one small step in its process. Is that how it works?**

The role is much wider than that. According to Anthropic's guide "Building effective AI agents," Advolve uses Claude to orchestrate its entire digital customer acquisition process. The system manages millions of ads at the same time across platforms. It does so with real-time data validation and dynamic budget allocation, so data is checked as it arrives and budgets are not fixed in place. The guide uses Advolve as its marketing example, under the description "automated multi-platform advertising at scale."